**Q: I'm deep in a Claude Code conversation and want to try a different approach as an offshoot of it. Is there something like a git branch for sessions?**

There is, and it's called forking a session. You have two ways to do it, depending on where you are. From inside the running session, type:

```
/branch
```

From the command line, resume the session by its ID and add the fork flag:

```
claude --resume <session-id> --fork-session
```

Replace `<session-id>` with the ID of the session you want to branch from. Both routes branch off an existing Claude Code session, so use `/branch` when the session is already open and the CLI form when you're starting from your shell.